**`setdefault` versus plain assignment in the Managed Agents `states` table**

`states.setdefault` and direct assignment give two different rules in the Python reference tool loop for Claude Managed Agents (beta; `anthropic` 2.19.0+, Python 3.11+), where `states` maps call IDs to their state. Confirmations go through `setdefault`, so the first processed `user.tool_confirmation` for a call is kept and later ones change nothing. Result events assign directly, so `"closed"` replaces whatever was stored.

```python
case "user.tool_confirmation":
    states.setdefault(event.tool_use_id, event.result)
case "user.custom_tool_result":
    states[event.custom_tool_use_id] = "closed"
```